**The Claude Code extension for VS Code used to show me every step my background sub-agents took. Now there's a single line. Where did the detail go?**

It's in `/tasks`, which keeps the full transcript. Claude Code 2.1.304, released October 19, 2026, changed how the VS Code extension displays background sub-agents: each one shows as one status line under its Agent card instead of streaming every step into the chat. Only the chat display became shorter. When you want to read what a background sub-agent did step by step, open `/tasks` and view its transcript there.